**My order tool returns 40 fields in a loose text format**

*It worked acceptably with direct calls. What should change before Claude calls it from code?*

Three things. In programmatic tool calling on the Claude API (code execution tool `code_execution_20260120` or later), Claude deserializes tool results in code, as in this Python line for a file tool:

```python
file_info = json.loads(await get_file_info({"path": path}))
```

First, return structured data: JSON or another machine-readable format works best for that kind of processing. Second, describe the output in detail in the tool description, covering the JSON structure and the type of each field. Third, trim the 40 fields to the data that is necessary, since concise responses keep processing overhead low. The result still travels as a string, so make sure it is one that Claude's code can deserialize.